**Is there a special SDK method for system messages?**

*I've been hunting through the Python client for something dedicated to sending system context to a Managed Agents session and found nothing. What am I missing?*

You use the method that sends the other session events. In the Python SDK, Claude Managed Agents (beta) takes system messages through `client.beta.sessions.events.send`, with the event type set to `system.message`. This call tells the agent the user's timezone:

```python
client.beta.sessions.events.send(
    session.id,
    events=[
        {
            "type": "system.message",
            "content": [
                {
                    "type": "text",
                    "text": "The user's current timezone is America/New_York.",
                },
            ],
        },
    ],
)
```

The text applies to the accompanying turn and every later one. It works only if the agent's primary model supports `system.message`; otherwise the API returns a `model_does_not_support_mid_conversation_system` validation error.